A developer who streams a Claude response in Go and also wants the finished message might look for a single getter on the stream. The Anthropic Go SDK's `client.Messages.NewStreaming` stream offers no `GetFinalMessage()` method for this. The way to the finished message is accumulation, feeding every event into an `anthropic.Message` through `message.Accumulate`.

```go
message := anthropic.Message{}
for stream.Next() { // stream from client.Messages.NewStreaming
    if err := message.Accumulate(stream.Current()); err != nil {
        log.Fatal(err)
    }
}
if err := stream.Err(); err != nil {
    log.Fatal(err)
}
```